Back in 2024, Kenji wired Claude to his restaurant's booking function so that it could make tool calls, meaning requests to run his function with filled-in parameters. Guests often wrote "table for Friday" with no party size, and he needed to know whether the model would ask them or guess.

The answer depended on the model. The Claude Cookbook guide "Retrieval augmented generation" (published July 2, 2024) recorded how the Opus and Sonnet models of that time differed when information for a tool call was missing. Opus was more likely to ask for clarification. Sonnet was more likely to infer or assume the missing parameters.

For Kenji, who wanted the guest asked, that pointed to Opus. These were tendencies and not guarantees, and the record gave no version numbers, so it describes only the models of that period.